**Lead status, origin and creation fields (Small Business plugin)**

The CRM field mapping in `crm-of-record.md`, part of Anthropic's Small Business plugin, names three lead fields for each of HubSpot, Salesforce and Zoho CRM, along with the statuses a skill excludes.

| Need | HubSpot | Salesforce | Zoho CRM |
|---|---|---|---|
| Lead status | `hs_lead_status` | `Status` | `Lead_Status` |
| Excluded statuses | `Unqualified` | the org's unqualified values | `Not Qualified` / `Junk Lead` |
| Where it came from | `hs_analytics_source` | `LeadSource` | `Lead_Source` |
| Created | `createdate` | `CreatedDate` | `Created_Time` |